A student working on an eviction defense suspects that someone at the clinic has handled the same question before, but she does not know which internal files are worth opening.

The `research-start` skill in the legal-clinic plugin, from Anthropic's anthropics/claude-for-legal repository, tells Claude to check the `## Seed documents` entries in the plugin's CLAUDE.md. These are files the supervising attorney uploaded at setup. Claude looks for items whose purpose or filename matches the research area, such as a prior memo on the same issue.

Matches appear in a "Seed documents to read first" block at the top of the roadmap. Each entry names the file, says why it matters for this question, and says what it likely covers versus where outside research is still needed. These files are the first lead only; the roadmap still covers statutes, case law areas, secondary sources and search terms.